**Is `state_changes` a running history of the session, or something smaller? What belongs in it?**

It covers only what changed since your previous state report. A driver for the SDK browser toolset (beta, Python and TypeScript) fills it in `_browser_state` (`browserState` in TypeScript) with opened tabs, download events, one entry for each navigation that its request hook blocked, and one entry for each native dialog it dismissed.

The entries for those last two cases take these forms in Python:

```python
anthropic.tools.browser.BetaNavigationRefused()
anthropic.tools.browser.BetaDialogDismissed(kind=..., message=...)
```

In TypeScript, write `{ type: "navigation_refused" }` and `{ type: "dialog_dismissed", kind, message }`. Three blocked navigations mean three refusal entries.